**Which Terraform resource defines the sandbox for a Claude agent's tools?**

*I want my Managed Agents agent to install packages, but I don't want it to have open internet access. How is that written in Terraform?*

Use `anthropic_beta_environment` from the Anthropic Terraform provider (beta). An environment is where the agent's tools run, here an isolated cloud container. This example gives the resource a `name`, a `description` and a `config`:

```hcl
resource "anthropic_beta_environment" "sandbox" {
  name        = "quickstart"
  description = "Cloud sandbox for the quickstart agent."

  config = {
    cloud = {
      networking = {
        limited = {
          allow_package_managers = true
        }
      }
    }
  }
}
```

Limited networking with `allow_package_managers = true`, as configured here, lets the container reach package registries and code hosts only. Your organization needs access to Claude Managed Agents to manage this resource.